`claude attach` connects your terminal to a Claude Code background session, one of the sessions managed in agent view (research preview). In v2.1.205 it began handling a session that is restarting by waiting up to about 60 seconds instead of failing. During the wait it shows a status line naming why.

```bash
claude attach <id>
```